**Where do the Memory Stores endpoints live in the Claude API, and what do they cover?**

Memory Stores is documented in the beta part of the Claude API reference on platform.claude.com, at `/docs/en/api/beta/memory_stores`. Every endpoint begins with the base path `/v1/memory_stores`. Three resources are covered: the memory stores themselves, the memories held inside a store, and memory versions. Stores are addressed from the base path, while the other two resources are nested beneath a particular store's ID:

```
/v1/memory_stores
/v1/memory_stores/{memory_store_id}/memories
/v1/memory_stores/{memory_store_id}/memory_versions
```

Keep in mind that this API is listed under beta in the reference.